Anthropic's November 19, 2025 article on creating Skills (custom instructions for Claude) suggests a shared document repository of skill specifications for sharing across an organization, regardless of team size. Smaller teams can use a template with name, description, instructions and version info. Medium to large teams should establish a governance process: skill owners for each domain (finance, legal, marketing), a central wiki or shared drive as the skill library, usage examples and common troubleshooting for each skill, versioning with a changelog, and quarterly reviews to update or retire outdated skills.